**Q: MCP already has authorization. Why does the roadmap treat agent identity as an open problem?**

The existing design was built around a different caller. As the Model Context Protocol (MCP) roadmap of 2026-11-16 puts it, MCP authorization assumes that a person with a browser is present at consent time. More and more often the caller is an agent instead. It might be a cloud workload with its own identity, an agent acting for a user who isn't there, or an agent that spawns sub-agents, which should receive narrower authority than their parent. Existing MCP servers lean on pasted API keys and long-lived refresh tokens. The roadmap therefore calls for a standardized way for servers to handle agent identities, with security improved by adopting existing standards. This is a stated goal and not a firm commitment.